**New to Zoom here. For a front-desk app that invites visitors and checks them in, which scopes should I look at?**

Look at the Visitor Management scopes, which sit under Zoom Rooms and begin with `visitor_management:`. The Zoom plugin's granular-scopes reference, in Anthropic's knowledge-work-plugins repository, lists six:

- `visitor_management:read:list_invitations` to get a list of visitors by location
- `visitor_management:read:invitation_details` for invitation details by invitationID
- `visitor_management:write:invitation` to send an invitation
- `visitor_management:update:invitation` to update one
- `visitor_management:delete:invitation` to delete one
- `visitor_management:write:check_in` to check in a visitor

Each comes in that plain form and in an `:admin` form, such as `visitor_management:write:check_in:admin`. Sending invitations and checking people in are separate `write` scopes.